A debugging conversation with Claude may already be underway in a Claude Tag thread when an admin connects Datadog. To use the new connection in that existing thread, tell Claude to use Datadog, naming the service. Starting a fresh thread in a channel where the connector is on also works, because new threads pick up the Datadog connector automatically.